**Disclaimers compared with qualifiers in the alts-brief skill**

Platforms attach two kinds of cautionary wording to their data, and the alts-brief skill in Anthropic's Claude for Financial Advisors plugin handles them in opposite ways when Claude prepares an alternative-investments brief.

| | Disclaimer, terms or disclosure text | A figure's own qualifiers |
|---|---|---|
| Examples | A platform's terms; the disclosure pages of a statement or export the advisor hands over | An as-of date, "estimate" or "approximately", the name a platform gives a metric |
| In the brief? | No: not quoted, paraphrased or summarized | Yes: it stays with the figure |
| What appears | The whole link, in the platform's entry in the Sources line, if the data pull returned one; otherwise nothing | The qualifier itself |

The skill's reason for excluding disclaimers is that a platform's terms are its own and change when it chooses, so a stored copy can go out of date. Claude is also told never to write disclaimer text itself and never to carry wording forward from another brief.

Context about figures is kept in other places too. Performance metrics (IRR, TVPI, DPI and RVPI, the return measures a platform computes for a private fund) sit in their own table, one row per fund, under a line stating that they are the platform's own computed figures, as of the report date, and whether they are net or gross. When no fund has any of the four, that table is dropped, and each fund's line under the position table names all four with a missing-data marker and the platform's reason.

As-of dates also drive a flag. Because private-fund net asset values typically lag a full quarter, any position dated more than about 100 days back is flagged as not current, so an old number isn't read as a sign that nothing moved.